**Hello! I publish a small gem and want an agent to check it on more than one Ruby release. What do I have to work with?**

A `cloud` sandbox in Claude Managed Agents (beta) has three Ruby versions installed: 3.1, 3.2 and 3.3. Running `ruby` without further steps gives you 3.3, the default.

To test on 3.1 or 3.2, the agent sources that version's `use-ruby-*` script. These scripts are on `PATH`, and sourcing one switches the current shell to the matching version, so the tests should run in that same shell afterward. For dependencies, Bundler and RubyGems are the package managers provided.

Keep in mind that this holds for `cloud` environments on Anthropic-managed infrastructure. Self-hosted sandboxes include only what your worker provides.